**Q: Plugin author here. My understanding is that Claude Code needs a restart to see a plugin's skills, and that I need `--debug` to learn why a hook failed. Still true?**

Claude Code 2.1.98 changed both points. That release improved `/reload-plugins` so that it picks up plugin-provided skills without requiring a restart. It also improved hook errors in the transcript: they now include the first line of stderr, the standard error output, so users can self-diagnose without `--debug`. Note that what the transcript gains is the first line of stderr, so put the most useful message of a failing hook there.